**Q: Unused skills: what's the single-agent-loop-kit's rule, and how do I see usage?**

The `skill/templates/CONTRIBUTING-skills.md` template in anthropics/single-agent-loop-kit says skills that nobody has loaded in a quarter get deleted. To see usage, it points to this command:

```
/skill-doctor
```

The quarter rule is one of two retirement rules in the template, and it looks at whether a skill gets loaded at all. The other rule applies at every model upgrade, when each owner reruns the with-and-without test for their skills and deletes the ones that no longer help. A skill can be removed under either rule.